Newsletters and promotional emails can be archived as they arrive in the email-agent demo of Anthropic's claude-agent-sdk-demos repository, using a TypeScript listener (a script triggered by an event) configured with `event: "email_received"`. An incoming email qualifies when its lowercased sender contains "newsletter", "noreply" or "no-reply", or its lowercased subject contains "unsubscribe". Any other email makes the handler stop at `if (!isNewsletter) return;`, where `isNewsletter` is the result of those checks. The example listener that does this has the id `auto_archive_newsletters` and lives in `auto-archive-newsletters.ts`.